**The server checks, your code decides what actually runs**

For a tool that you define in Claude Managed Agents (beta), checking and executing can be split. The server looks at every call Claude makes to the tool, and your application, which performs the operation, carries out just the allowed ones. Honoring the result is up to your code, because Claude does not run custom tools. To turn the check on, add this to the custom tool:

```json
"permission_policy": { "type": "auto" }
```

The same setting is `permissionPolicy` in the Java and PHP SDKs and `PermissionPolicy` in the C# and Go SDKs.